**Q: What's in the header block of the deployment-orchestrator agent file in the `enterprise-devops` sample?**

Two fields. The file `agents/orchestration/deployment-orchestrator.md`, part of the sample `enterprise-devops` Claude Code plugin in the plugin-structure skill of Anthropic's plugin-dev plugin, opens with YAML frontmatter (the metadata block between `---` lines) that holds a `description` and a `capabilities` list:

```markdown
---
description: Orchestrates complex multi-environment deployments with rollback capabilities and health monitoring
capabilities:
  - Plan and execute multi-stage deployments
  - Coordinate service dependencies
  - Monitor deployment health
  - Execute automated rollbacks
  - Manage deployment approvals
---
```

After the closing `---` comes a Markdown body. It covers the agent's expertise, its orchestration process, and its integrations with MCP servers, monitoring tools and notifications.